A software architect sketching a system that reads long medical charts is curious how a company in production divided the work among models. Anthropic's case study says Carta Healthcare implemented a two-phase extraction pipeline. In phase one, Claude Haiku 3.5 and Claude Sonnet 4 extracted relevant information from medical documentation, processing both structured data and unstructured clinical notes. In phase two, Claude Sonnet synthesized all the extracted evidence, scoring and ranking it, to formulate suggested answers to clinical registry questions. According to the case study, this improved accuracy and reduced the validation burden on abstractors, the trained staff who answer those questions. They now validate findings rather than hunt for them.